**Q: `claude mcp add` used to report success on my work laptop. After updating Claude Code, it refuses and says only plugins can provide servers. Did the update break something?**

No. Your organization's managed settings set `strictPluginOnlyCustomization` to `true` or to a list that includes `mcp`. Under that setting, Claude Code doesn't load MCP servers from `~/.claude.json` or `.mcp.json`. So `claude mcp add` and `claude mcp add-json` exit with code 1 and a message that begins:

```text
Cannot add MCP server: your organization's managed settings allow only MCP servers that plugins provide.
```

Before v2.1.284, with that setting in place, the commands saved the server and claimed success, but the server never loaded. Install a plugin that provides the server, or ask your administrator to make it available.